`Synced from claude.ai` is the heading in the output of `claude plugin list` that confirms Claude Code has downloaded a plugin's claude.ai copy. It matters when moving off the deprecated `claude-community` marketplace. A user who signs in to Claude Code with a claude.ai account adds the plugin at claude.ai/plugins and starts Claude Code again, which downloads the plugin in the background. Then, in the shell:

```bash
claude plugin list
```

The plugin appears as `<plugin>@synced` under that heading. It can show as not loaded until the community copy is disabled.